An energy utility's developer is filling in Anthropic's application after a field-service software vendor, whose product uses Claude, sent a link. For the security contact, she plans to list either an outside consultant's address or a colleague who answers only during office hours. Neither meets the requirement. When a company applies from a vendor's link for zero data retention or Enterprise Frontier Safeguards (in beta), the Verification Portal, Anthropic's site for applying to programs, needs a security contact who is reachable 24/7. That contact also has to be on the company's email domain, which rules out the consultant's external address. The utility's security team is the place to get this detail, and asking early keeps it from holding up the rest of the form.